**From a later retry to a key check**

Trying again later is the first move for some Safety Cases API failures, and on Claude Models on Google Cloud (Anthropic managed) or Claude Platform on AWS it goes together with staying inside the rate limit for flagged message reads. The statuses concerned are 429 and 503. If retries of a message read bring only more 503s, examine any customer-managed key on the workspace. Should the message still not load, use another route, such as its Transcript or your own logs.